"Do we need three environments or two?" asks a developer at a language-learning company. Staff already have their own. The company sells businesses a conversation partner and a vocabulary grader, which were classified differently, and she has drafted a separate customer-facing environment for each.

Two are enough. Offerings that provide Enterprise Frontier Safeguards (EFS) to end customers, meaning your own customers, are classified as promptable or non-promptable. The organization rule covers both kinds: serve end customers from an external organization, apart from the one you use internally. The promptable conversation partner and the non-promptable grader can share that external organization.

Sharing is also allowed where a different container is required. Both kinds can use the same separate project with Claude Models on Google Cloud (Google managed), or the same separate account on Amazon Bedrock. User profile rules still differ between the two kinds.